# How to build and release the QuickDesign CLI

These steps are for contributors and maintainers of `@quickdesign/cli`, the npm package that provides the `quickdesign` command.

## Set up a development copy

```bash
git clone https://github.com/ottasilver/quickdesign-cli
cd quickdesign-cli
npm install
npm run build
npm link

export QUICKDESIGN_BASE_URL=http://localhost:3001
export QUICKDESIGN_TOKEN="<your local supabase jwt>"
```

Running `npm link` puts `quickdesign` on PATH. The two variables aim the CLI at a local BFF, the QuickDesign backend, and authenticate with a local Supabase JWT.

## Know what the package carries

Besides the binary, the npm package bundles a Claude Code skill: `SKILL.md` plus per-domain reference docs on image, video, Spy Brands, Brand DNA and UGC pipelines. Users are advised to install it with `quickdesign init`, which copies it to `~/.claude/skills/quickdesign/`, where Claude Code picks it up on the next session. Anyone who wants to inspect or copy it by hand finds it at `$(npm root -g)/@quickdesign/cli/skills/quickdesign/`.

## Prepare the repository once

1. On npm, create a granular access token with scope `@quickdesign`, read+write permission and bypass-2FA.
2. Store it in the repository as a GitHub secret called `NPM_TOKEN` (Settings → Secrets and variables → Actions).

## Cut a release

GitHub Actions handles publishing through `.github/workflows/publish.yml`, and a tag push to `main` triggers `npm publish`.

```bash
npm version patch        # or: minor / major
git push --follow-tags

gh workflow run publish.yml -f dry_run=true
```

The last line performs a dry run. Before publishing, the workflow compares the git tag with `package.json#version`; a `v0.1.2` tag against a `package.json` version of 0.1.1 fails loudly instead of mis-tagging the release.